**Making a Claude Code skill run only when you ask**

Tagging a version and pushing it so CI can publish has side effects, so you want it to begin on your command rather than on Claude's initiative. A skill, which is a saved procedure in Claude Code, can be restricted that way with one frontmatter setting: `disable-model-invocation: true`. In `.claude/skills/release/SKILL.md`, the frontmatter sits above the numbered release steps, and typing `/release` yourself becomes the only way to run them:

```markdown
---
name: release
description: Cut a new release. Bumps the version, writes the changelog entry, tags it and pushes the tag so CI can publish.
disable-model-invocation: true
---
1. Make sure you're on main with a clean tree. If not, stop and ask.
```